**`pause_turn` delays a late result**

`pause_turn` on a Claude Messages API response with an unfinished server tool or MCP connector call means that a late result, the later-arriving output of an async call, should wait. Send it after the next response that isn't paused. No error enforces this, because the API accepts a late result alongside the paused response. The risk, on models that support async tools, is that Claude might treat it as text in the other tool's output, tell the user, and wait.